**Does a quiet design count as bold?**

Marco curates a small gallery and wants a calm, sparse website. He wonders whether instructions that push Claude toward striking design will force something loud on him.

The frontend-design skill, an example set of custom instructions for Claude in Anthropic's November 19, 2025 article "How to create Skills: Key steps, limitations, and examples", asks Claude to pick an extreme tone, and minimalism is among the options. Its list for inspiration covers brutally minimal, maximalist chaos, retro-futuristic, organic/natural, luxury/refined, playful/toy-like, editorial/magazine, brutalist/raw, art deco/geometric, soft/pastel and industrial/utilitarian.

According to the skill, bold maximalism and refined minimalism both work, because "the key is intentionality, not intensity." What it calls critical is choosing a clear conceptual direction and executing it with precision. A sparse gallery site fits that rule as well as a crowded one.